The `verify-gate` hook belongs to the example Claude Code config in Anthropic's repository anthropics/cwc-long-running-agents. It denies writes to `test-results.json`, the project's results file, until the agent has opened evidence such as a screenshot or console log. The project's CLAUDE.md, which lists conventions for a long-running agent, describes the hook to Claude and adds the instruction "Do not try to work around it."